**Q: Odd one. Claude in Chrome stopped working for our users, but the rest of Claude Desktop is fine. We use a proxy and have IP allowlisting enabled for Claude. What's going on?**

That pattern matches an egress problem with `bridge.claudeusercontent.com`. Anthropic compares connections to this host with your organization's IP allowlist, using the address that they arrive from. When your proxy sends the host's traffic out through an address missing from the allowlist, Claude in Chrome and other features that connect through the bridge stop working, while the rest of the app keeps working.

Send that host through the same proxy egress as `claude.ai` and `api.anthropic.com`. Failing that, allowlist the egress address for it, but only if the address is dedicated to your organization.